**Getting session data and colored text into a Windows status line**

To use session details such as the model's name in the line above the message box, a Windows script for Claude Desktop on third-party (3P) first takes the single JSON line from standard input and converts it to an object:

```powershell
$line = [Console]::In.ReadLine()
$session = $line | ConvertFrom-Json
```

The name is then in `$session.model.display_name`, though `model` is left out when it has no value. For color, the script joins an escape character to an ANSI code:

```powershell
$esc = [char]27
$yellow = $esc + '[33m'
$reset = $esc + '[0m'
```

The finished text of this PowerShell status line script goes out through `Write-Output`.